An internal help desk bot works with one team's API key, but a second team's key gets a 403 from the Claude API on the same resource. The second team assumes their key is broken and asks for a replacement.

A 403 has the error type `permission_error`. It says that the API key does not have permission to use the specified resource. A malformed, revoked or expired key produces a different response, 401 `authentication_error`. The developer should check the organization's access and the workspace settings in the Claude Console at https://platform.claude.com.

A second cause applies to Claude Code and the Claude Agent SDK: continuing a conversation from another organization can cause a 403. If the help desk bot is built on the Claude Agent SDK and picks up earlier conversations, the developer should check which organization the failing conversation came from.